**My error handler never fires when a safety check blocks Claude Opus 5.6. Shouldn't the Claude API return an error?**

It doesn't. When a safety classifier stops Claude Opus 5.6, the API sends back a normal response, and the signal is `stop_reason: "refusal"`. Check for that value in your regular response handling.

To learn which area triggered the stop, read the category field. Its spelling depends on the SDK language:

| Where | Field |
| --- | --- |
| API response | `stop_details.category` |
| Java, PHP | `stopDetails.category` |
| C#, Go | `StopDetails.Category` |

The field names the category only if the refusal has one, so your code should also handle a refusal with no category.